The `compileall` run is the one check that must pass after Python code has been migrated from 0.x to 1.x of the `anthropic` SDK. Here `<scope>` stands for the files or directory covered by the upgrade.

```bash
python -m compileall -q <scope>
```

Two more checks accompany it, each under a condition. The project's type checker is run if one is configured, and the test suite is run if it can execute without credentials.